Enterprise Frontier Safeguards (EFS) is an Anthropic offering for enterprises that, by Anthropic's description, detects sophisticated misuse while remaining compatible with zero data retention. EFS was in public beta as of November 23, 2026. That is the date on which Anthropic published its interview with Todd Lohr, KPMG US Vice Chair and Head of Client Technology & Innovation, and described EFS as "now in public beta." KPMG had received an early look at EFS.